# Base64-wrapped header values in MCP Streamable HTTP

SEP-2243, a Model Context Protocol (MCP) proposal titled "HTTP Header Standardization for Streamable HTTP Transport", was created on 2026-02-04 and has reached Final status. It mirrors fields from the JSON-RPC body of a request into HTTP headers. Values that cannot travel as plain header text, such as non-ASCII strings or strings containing newlines, are Base64-encoded and placed between the prefix `=?base64?` and the suffix `?=`. The SEP's conformance tests sort incoming values into three groups.

**Correctly wrapped and correctly encoded.** A server that receives `=?base64?SGVsbG8=?=` decodes it to `"Hello"` and then validates the result.

**Correctly wrapped but badly encoded.** When both markers are present, the content between them has to be valid Base64. The value `=?base64?SGVsbG8?=` has invalid padding, and `=?base64?SGVs!!!bG8=?=` contains invalid characters. In both cases the server MUST reject the request with HTTP 400 and the `HeaderMismatch` error code. The SEP gives that code as `-32001`, and the current specification uses `-32020`. A network intermediary, such as a proxy or load balancer, MAY reject these requests with a 400 status code.

**Not wrapped.** The server treats any of the following as a literal value and does not decode it:

| Value | What is wrong with the wrapper |
| - | - |
| `SGVsbG8=` | The prefix is missing. |
| `=?base64?SGVsbG8=` | The suffix is missing. |
| `=?BASE64?SGVsbG8=?=` | The prefix is not lowercase. |

The last row is easy to get wrong. Header names such as `Mcp-Method` are case-insensitive, but the Base64 prefix is recognized only in lowercase. These rules describe the design as accepted, and the current MCP specification is authoritative.